An IT administrator at a logistics firm on a Claude Enterprise plan gets a ticket: a dispatcher can hand multi-step jobs to Claude on her office computer but finds no such option on her phone.

The feature is Claude Cowork, where Claude carries out complex tasks on a user's behalf, and its availability depends on plan and surface. Cowork is offered on paid plans: Pro, Max, Ultra, Team and Enterprise. In Claude Desktop for macOS, Windows and Linux (beta), every paid plan has it; the app can be downloaded or updated at claude.com/download. On the web and Claude Mobile, Cowork is available on Pro, Max, Ultra and Team plans (in beta on Team), while Enterprise plans get it only when an owner enables it. The administrator therefore asks an Enterprise owner to enable Cowork for web and mobile.